**Q: We send some traffic on Claude Platform with user profiles. Several of those messages got flagged, and the Safety Cases API keeps returning 404 when I read them. Are the profiles related?**

They may be. On Claude Platform, two possible causes of a lasting 404 on a message read involve user profiles. The first is that you sent the message with a user profile and your credential can't read messages of that kind. The second is a mismatch between the `anthropic-user-profile-id` header and the message you are requesting, so check the header's value.

Keep the general causes in view too: the message might have expired, might no longer be flagged, or might not be listed by any of your Safety Cases.